**Sessions that do not recover from a too-long error**

A third-party (3P) Claude Desktop session can respond to a provider's too-long error by compacting the conversation and retrying, in cases where that error is what triggers compaction. The recovery depends on the session receiving the error exactly as the provider sent it. Recovery from rejected thinking blocks is affected by the same gateway behavior. The LLM gateway requirement behind both is to forward the provider's errors unchanged, meaning the status code as well as the error body.